**Q: Our GA4 key event totals look too good to be true, and I suspect something is being counted twice. Does PaidSync's Google Analytics plugin for Claude have anything for that?**

The skill you want is `ga4-key-events-check`, one of the six in Google Analytics Skills by PaidSync.ai. Its job is to check that key events in Google Analytics 4 (GA4) count real results. It looks at which events are set as key events, whether each of them fires, whether there is double counting, which counting method is in use, and whether events are firing on page load. Marking or unmarking key events is handled by a different skill in the plugin, `ga4-tracking-fix`.